Two teams at Ingrid's company both run Claude Code v2.1.309. One team's refusal-tracking records dried up, while the team working through Amazon Bedrock still produces them. Ingrid, who owns the collector, wonders which setup is broken.

Both can be behaving as designed. The records are `claude_code.safety_event`, an OpenTelemetry event that Claude Code has stopped sending. On v2.1.307 through v2.1.311, a session stops sending it at its next feature-flag refresh. A session that doesn't fetch feature flags can keep sending it, and sessions on Amazon Bedrock, Google Cloud's Agent Platform, or Microsoft Foundry are examples.

The Bedrock team's stream won't outlast an upgrade, because v2.1.312 and later don't send the event and no setting enables it. Ingridshould move both teams' reports on refused tool calls to the `claude_code.tool_decision` event.